**Q: I heard Gusto took humans out of its contract process entirely by using Claude. Did it?**

No, a person remains involved. According to Anthropic, one member of Gusto's commercial legal team built a tool with Claude in a few hours. The tool turns negotiated terms into signature-ready contracts, and turnaround went from over a week to hours. That same team member still reviews anything negotiated. Anthropic gave the Gusto example in its article "More ways to work with Claude: Sheets, Whiteboards, and Interactive Connectors," among customers whose teams use Claude for work outside coding.